While reading about the rewrite of the MCP Inspector, a software architect notices that three separate front-ends are planned. She has seen projects like this duplicate their protocol code three times, and she wants to know whether a common layer exists and when its design stops moving.

That layer is Inspector Core. In the charter of the Model Context Protocol's Inspector V2 Working Group, it is the shared-code architecture that provides common MCP and protocol interfaces for the Web, CLI and TUI Inspectors. The charter's target for finalizing the Inspector Core architecture is the end of Q1. Bob Dickinson owns that work item. Technical design within the group's scope is decided by working group consensus, so her feedback on the architecture belongs in the weekly Wednesday session at 11:00 America/New_York or in GitHub Discussions in `modelcontextprotocol/inspector`.